**Decision Guide: Does Adspirer Search Ads Match Your Work?**

Adspirer Search Ads is a Claude marketplace plugin for paid search advertising. Four questions help compare what it offers with what a team needs.

**Who runs the campaigns?** Adspirer is built for in-house teams and for pay-per-click (PPC) agencies. It manages multiple brands and client accounts, which is relevant to a company with several brands or an agency with several clients.

**Which campaign types are involved?** On Google Ads, coverage extends to Search, Shopping and Performance Max campaigns. On Microsoft Advertising (Bing Ads), it extends to search and shopping. A team can check its own campaign mix against those five entries.

**What reporting and diagnosis is needed?** The plugin includes three kinds:

- Wasted-spend audits are included.
- Reporting covers ROAS (return on ad spend), CPA (cost per acquisition) and CPC (cost per click).
- Diagnostics cover Quality Score, a rating that ad platforms use for ad quality.

**What working relationship is wanted?** In the words of its listing, Adspirer is "an AI performance marketer for search engine marketing (SEM) that works like a member of your team." That description is the listing's own claim about the product, and it casts the plugin as a colleague in paid search work.